**Q: Since I can update a workspace's rate limit from the Anthropic Go SDK, I figure `client.Organization.RateLimits.Update` changes the org-wide ones. Is that correct?**

It is not, because `client.Organization.RateLimits` has no `Update` method. In the Anthropic Go SDK (anthropic-sdk-go), `List` is the only method on that service. It takes a context and an `anthropic.OrganizationRateLimitListParams` query, sends GET /v1/organizations/rate_limits, and returns the organization-level rate limits as `(*pagination.PageCursor[anthropic.OrganizationRateLimit], error)`. The update capability that you have seen belongs to workspace rate limits: `client.Organization.Workspaces.RateLimits` offers both `List` and `Update`.

```go
limits, err := client.Organization.RateLimits.List(
	ctx,
	anthropic.OrganizationRateLimitListParams{},
)
// limits is *pagination.PageCursor[anthropic.OrganizationRateLimit]
```